# Worked example: an existing MCP Working Group adopts a charter

Consider a hypothetical Model Context Protocol (MCP) Working Group named `example-wg` that was already active when SEP-2149 was accepted. SEP-2149 (MCP Group Governance and Charter Template, created 2025-01-15, now Final and preserved as a historical record) introduced a standard charter, the document in which a group sets out its mission, scope, leadership and work. The transition ran as follows for such a group.

**Standing.** The group was grandfathered in. It counted as a valid group and had no need to re-apply through the formation process in Section 1.9 of the SEP. It did owe a charter conforming to the Part 2 template within 8 weeks of the SEP's acceptance.

**Author.** Drafting fell to the group's Leads. In an Interest Group, MCP's discussion-oriented group type, the Facilitators held the same duty.

**Starting point.** The SEP's reference implementation supplied a copyable template, linked from the Working and Interest Groups page on modelcontextprotocol.io. Both pages were added to `docs/docs.json` under the Community → Governance navigation group.

```
docs/community/charter-template.mdx
```

**Destination.** Conforming charters belonged at `docs/community/<name>/charter.mdx`, so this group's path would be:

```
docs/community/example-wg/charter.mdx
```

**Approval.** Core Maintainers, a role on the contributor ladder defined in SEP-2148, reviewed and approved the draft. They did so for Working Group and Interest Group charters alike.

**Work in the meantime.** Nothing paused during the 8 weeks. `example-wg` kept operating under its current processes while the charter was being written and reviewed.